A financial analyst opens a labeled workbook with Claude for Excel. Her company has set Claude to leave workbooks with that label unread, and she wonders whether the rule holds at every moment once it is set.

There is a stated gap. Sensitivity label blocking, which Anthropic announced on November 18, 2026 as a public beta on Enterprise plans, lets an organization pick Microsoft Purview sensitivity labels whose files and email Claude won't read. The Claude add-ins for Word, Excel, PowerPoint, and Outlook need to load the organization's list of blocked labels. If an add-in can't load that list, Claude may read blocked content until the list loads. Anthropic describes the blocking as best-effort and says it supplements, and does not replace, an organization's own data protection controls, so the analyst shouldn't treat the add-in's block as certain.